For bar-date screening, the invention-intake skill in Anthropic's ip-legal plugin (claude-for-legal repository) has Claude ask about six kinds of event. These are papers submitted to journals or conferences; talks at conferences, meetups or internal company events open to non-employees; posts to public repos, blogs, social media or forums; product releases, even in limited beta; sales activity including quotes, RFP (request for proposal) responses and offers for sale; and disclosures to investors or board members not under NDA. Submission is not publication, but the journal's policy and any preprints must be checked.